**Worked example: one client engagement mapped to TRY's uses of Claude Enterprise**

TRY is a Norwegian advertising and marketing group that uses Claude Enterprise. The engagement below is hypothetical, but every use of Claude and every result in it comes from Anthropic's case study of TRY.

*Winning the work.* A request for proposal (RFP) arrives. TRY uses Claude for proposal writing assistance, RFP response optimization, competitive differentiation strategy, and budget justification and presentation. According to the case study, TRY's capacity to respond to RFPs increased.

*Understanding the client.* The client sends long background material. One of TRY's client service uses for Claude is extracting key insights from complex client documents. The strategy team can add market and competitive analysis. The case study reports that research processes that once took days were completed in hours.

*Shaping the idea.* Claude serves TRY as a "strategic AI sparring partner" in client strategy development. It is also used to enhance creative briefs and to test and refine concepts.

*Producing content.* TRY applies Claude to content strategy, media analysis and trend identification, adaptation of content for multiple channels, and generating a tone of voice and keeping it consistent. First-draft quality improved at TRY, the case study says, so fewer revisions were required.

*Running the account.* Throughout the engagement, Claude is used for meeting summaries and action item tracking, for turning technical information into clear client communications, and for automating routine client communications. The case study reports that the lighter administrative load on creative and strategic staff led to greater job satisfaction.